`user_profile_id` is the optional Update Workspace body parameter in the Claude API that attaches a user profile to a Workspace. From then on, every inference request through the Workspace must name that profile, and the API rejects requests that name none or a different one. The value can't be replaced or removed, and sending the same ID again changes nothing. Deleting the profile is blocked until every Workspace that has it is archived.

```json
{
  "user_profile_id": "uprof_01SDCCSbTxrXDpWc1phhtcfK"
}
```